**Keep the events, drop the session**

Transcripts in Claude Managed Agents (beta) stay until you remove them, so unneeded sessions should be deleted, and any events worth keeping should be saved in logs you own. You also want to hear when a session terminates, hits its budget or falls idle, and an idle session calls for a look at the reason. Session deletion handles the cleanup, and webhooks drive the alerts.